# How to continue a claude.ai cloud session in VS Code

A cloud session is a Claude Code session that you started on claude.ai. The Claude Code VS Code extension can pick one up on your computer, provided that you signed in with a claude.ai subscription.

## Steps

1. Click the **Session history** button at the top of the chat panel, or click the Claude icon in the Activity Bar to open the sessions list.
2. Select the **Cloud** tab. In versions before v2.1.333, the tab to click is **Web**.
3. Select the session you want.

If your open folder is a GitHub repository, the tab lists only the sessions for that repository.

## What you get is a copy

The extension downloads a copy of the conversation history. Changes you make in VS Code after resuming don't sync back to claude.ai.

## Branching or starting other work

To test a second approach that keeps the same history, wait until Claude finishes responding and type this in the prompt box:

```text
/fork
```

For a different task that should run in parallel, open the Command Palette (`Cmd+Shift+P` on Mac, `Ctrl+Shift+P` on Windows/Linux) and run **Claude Code: Open in New Tab** or **Claude Code: Open in New Window**.

## After a reload or restart

Where you keep the chat panel decides what returns when you reload the window or restart VS Code. A conversation in an editor tab is restored along with the tab. One in the sidebar returns only when you sent a message, or Claude completed a response, in the previous 10 minutes. Past that window, reopen it yourself from Session history or the sessions list.